**Q: Headers for the deployment archive endpoint? Which ones does it take, and which are mandatory?**

The Claude API's Archive Deployment endpoint (`POST /v1/deployments/{deployment_id}/archive`, in the Managed Agents beta) lists three headers, and each one is marked optional:

| Header | Type |
|---|---|
| `anthropic-version` | string |
| `anthropic-beta` | array of `AnthropicBeta` values |
| `anthropic-workspace-id` | string |

Although they are optional, Anthropic's example requests do send two of them every time: `anthropic-version: 2026-10-21` and `anthropic-beta: managed-agents-2026-04-01`. The third, `anthropic-workspace-id`, appears in the example for Claude Platform on AWS. Authentication is handled apart from these three: the direct Claude API example passes `Authorization: Bearer $ANTHROPIC_API_KEY`.